At a small museum, a developer named Olu wants visitors to send a photo of an exhibit along with a typed question and get a reply from Claude. He also wants to measure how large each submission is.

The Claude API beta reference gives him one endpoint for each job. Create a Message accepts a structured list of input messages with text and/or image content, and the model generates the next message in the conversation. A photo and a question can travel together because the input may hold both kinds of content. Count tokens in a Message returns a count of the number of tokens in a Message.

```
POST /v1/messages
POST /v1/messages/count_tokens
```

Olu uses the first path to get the reply and the second to get the token count. Both use the `POST` method.